**Three meanings of "command" in Claude Code**

The word "command" has three unrelated uses in Claude Code:

- A prompt command is a reusable instruction invoked by typing `/name`, such as `/clear`.
- A CLI subcommand belongs to the `claude` CLI, such as `claude mcp add`.
- The `command` field of a stdio MCP server entry specifies the executable that Claude Code launches to start the server.

The last two have no connection to the `/name` commands typed in the prompt.